**Worksheet links suddenly refused**

A tutoring service passes links to scanned worksheets to Claude Opus 5.6. One afternoon, live requests start failing with `organization_media_urls_disabled`, and the nightly message batch (many Messages API requests submitted together) returns `errored` for each linked worksheet.

An admin has turned off **Allow images and PDFs by URL** on the Claude Console's **Capabilities** page. While it is off, any Messages API request holding an image or PDF with a `url` source fails with that code, and each such batch request gets an `errored` result. Base64 data and `file_id` references from the Files API still work, so this Python SDK call embeds the scan:

```python
import anthropic

client = anthropic.Anthropic()
message = client.messages.create(
    model="claude-opus-5-6",
    max_tokens=1024,
    messages=[
        {
            "role": "user",
            "content": [
                {
                    "type": "image",
                    "source": {
                        "type": "base64",
                        "media_type": "image/png",
                        "data": worksheet_data,  # base64-encoded scan
                    },
                },
                {"type": "text", "text": "Check these answers."},
            ],
        }
    ],
)
```

The setting is offered only on the Claude API, Claude Platform on AWS, and Claude Models on Google Cloud (Anthropic managed).